**Q: I assumed `removeRules` in the TypeScript Agent SDK only needs the list of rules. Why does its type want more?**

In the `PermissionUpdate` type, which describes operations for updating permissions, `removeRules` has the same fields as `addRules` and `replaceRules`. All three take `rules`, a `PermissionRuleValue[]`, and a `behavior` (`"allow"`, `"deny"` or `"ask"`), plus the `destination` that every variant carries:

```typescript
{
  type: "removeRules";
  rules: PermissionRuleValue[];
  behavior: PermissionBehavior;
  destination: PermissionUpdateDestination;
}
```

The remaining operations swap in other fields. `setMode` takes `mode`, a `PermissionMode`. `addDirectories` and `removeDirectories` take `directories`, a `string[]`. None of those three has `rules` or `behavior`.